Some legal departments write to outside counsel very tersely, in a style summed up as "one line, first name, done." For them, a drafted status request drops the itemized list and follows the short form, because the house tone set in the plugin's `CLAUDE.md` takes precedence over any standard layout. Declining to impose a minimum template is a stated limit of the `/oc-status` skill in litigation-legal, from Anthropic's claude-for-legal GitHub repository.